Metal, according to its Claude marketplace listing, supports five kinds of work: finding relevant firm history, inspecting source documents, reviewing deal context, mapping contacts and running approved workflows. The listing attaches one condition to all of them, which is that Metal does this work "while respecting each user's Metal permissions."